**Q: How do I get my skills into project threads that run in the cloud?**

Enable the skills for your claude.ai account. In Claude's Projects feature, in public beta on Pro, Max, Ultra, Team, and Enterprise plans, a cloud thread is a cloud session that Claude starts to handle one task. Cloud threads load the skills you have enabled on the account.

There is one exception: some threads in a self-hosted environment don't load them. Having a skill installed only on your own machine isn't enough either, because cloud threads don't have those local installs. A thread that Claude runs on your computer through Remote Control uses the skills installed there.